More than 50% extra cost is what Anthropic measured on Claude Sonnet 5.5 and Claude Opus 5.5 when it held the 5-minute prompt cache open with keep-alive refresh requests through a 45-minute pause before each turn. Shorter waits narrowed the difference without reversing it: at 6-minute pauses the refreshes were still a few percent more expensive. The cheaper option in both cases was the 1-hour cache duration. Select it on these models when all turns follow a pause above 5 minutes and few pauses go past an hour.